A retired teacher heard from her grandson that Anthropic's assistant now ran on phones like hers, a device running Android. She wanted to know where to find it and what the first step was. The Claude Android app, which Anthropic announced on July 16, 2024, is available on Google Play, and Anthropic's instruction for getting started is to download it there. Anthropic also stated that the app is free and accessible with all plans. For the teacher, the process begins by opening Google Play on her phone and downloading the Claude app.